**Q: I came across something called Solve Intelligence in the Claude marketplace. What is it for?**

Solve Intelligence is listed in the Claude marketplace as a plugin for patent work, and its tagline is "Search, draft, and chart patents". The plugin connects Claude to Solve Intelligence so that patent workflows can be carried out directly in Claude. The tagline's three verbs give the outline: searching, drafting and charting patents. Its marketplace listing fills in some of the detail, saying that users can search patent and non-patent literature, ask Claude to find prior art, and have it analyse or draft patent documents.